**Our designer already signed up for Claude on her own using her work email. Will inviting that same address to our Team plan fail or overwrite what she has?**

You can go ahead and invite her. A person who already uses Claude personally with a work email can be invited to a Claude Team or Enterprise plan. Once she joins, she'll have two accounts: the personal one and the Team or Enterprise one.

Switching is done from a menu. She clicks her initials or name in the lower left corner of Claude and toggles between the accounts there. She can keep both unless your organization has claimed her account. The address also has to use one of your organization's allowed email domains.